The multimodal cookbook recipe for Claude vision, at https://platform.claude.com/cookbook/multimodal-getting-started-with-vision, collects tips and best-practice techniques for working with images as input. Interpreting charts and extracting content from forms are two example tasks it addresses. A developer who also needs the request format can pair it with the Messages API reference at https://platform.claude.com/docs/en/api/messages/create, which includes example API calls involving images.